An agency developer, Jonas, works with a client whose sites share one name across several domain endings. Hoping to cover them all in one line, he wrote `example.*` into the list of hosts that Claude Code's sandboxed commands can reach without a prompt. The entry had no effect at all.

Wildcards in Claude Code's `sandbox.network.allowedDomains` setting work in the leading position: `*.example.com` matches subdomains of `example.com`. A `*` placed inside a name or at the end of it, as in `example.*`, matches nothing. The `sandbox.network.deniedDomains` block list uses the same wildcard syntax.

Jonas has to spell out each domain, adding a leading wildcard entry wherever he needs subdomains too:

```json
{
  "sandbox": {
    "network": {
      "allowedDomains": ["example.com", "*.example.com", "example.org"]
    }
  }
}
```